Two clients share one conversation store in a knitting-pattern helper on Claude Haiku 5.5. The phone app sends each message's content as a bare string, while the web app wraps the same words in one text block. A customer who switches devices mid-chat resends old messages in the other form.

That switch is safe under preserved thinking, the Claude API check that compares the resent conversation with the record in each `thinking` block's `signature`. String content and a single text block holding the same text are treated as equal, so earlier reasoning stays valid.

The `prefix_diff.py` script, which compares consecutive captured requests, ignores this difference too. Its header lists further small cases that it skips, including one turn split into several messages. The tolerance covers the packaging only: if either client alters the wording or the spacing inside the text, the difference counts as an edit.